**Adapting a streaming client to resumed turns**

A client that displays Claude's streamed output needs extra handling once turns can be resumed. It must keep building each block from all deltas while hiding any `replayed: true` delta whose output the user has already seen. After a stream `error` event on a resuming request, it removes the failed stream's new output from the display and resends the request with the same token. This handling reflects the response fields, stop reasons and stream events that are particular to the Resumable Messages beta (header `resumption-2026-10-08`).